# Support thread: surprises from a first workflow run on Claude Managed Agents

*The customer uses dynamic workflows (beta, header `managed-agents-2026-04-01`), in which an agent writes a program that runs many agents, and the server executes it as a workflow run.*

**Customer:** I asked for a report, and a run started with no confirmation. Is that a bug?

**Support:** It is expected. No approval step exists, and the agent starts the run in the same turn that it writes the workflow. To see the plan first, tell the agent to describe the run and wait for your approval.

**Customer:** The agent then ended its turn, but work is still going. A second run is open too.

**Support:** Runs execute in the background. The agent can end its turn, keep working, or check on a run, and a session can hold several open runs. Ask the agent to stop any run you don't want.

**Customer:** The same section was drafted three times. Were those failures?

**Support:** They may be a loop. Inside a phase, which is a named stage, the program can repeat work based on an agent's result, such as revising a draft until a review passes or the set rounds are used up. Failures follow another path. The server usually runs a failed agent once more on a new thread while the others continue. If it fails again, the program handles that or lets it end the run.

**Customer:** Can I influence that?

**Support:** Yes. You can guide how the work is split and what a run does when an agent fails. Also tell the agent to report what failed, because a run with a handled failure can end `completed`.